A C# developer is porting a Python admin panel for an email-filtering product. The old code loops over a customer's Anthropic access entries and treats any name it finds as something the customer has. The ported panel lists everything for everyone.

The data comes from `programs`, a field on each Claude Platform user profile (the record that identifies one end customer's traffic to Anthropic). It is keyed by program, with keys such as `cyber` and `efs`, short for Enterprise Frontier Safeguards. The C# and Go SDKs capitalize these names: `Programs`, `Cyber` and `Efs`.

Every user profile carries every key, so finding a key proves nothing about the customer. The panel has to read the value. It is either `null`, meaning no status to report, or an object whose `status` is `active`, `pending` or `rejected`. Only `active` means the program applies.